An event-ticketing company tries to start an agent session for seating changes and gets status 400 with the code `async_tools_unsupported`. The engineer suspects the model, but the message reads `is not available for this session`.

For Claude Managed Agents (beta, header `managed-agents-2026-04-01`), this wording is about availability. Anthropic doesn't offer async tools to this caller or for this session's configuration, or it has stopped offering them. A model lacking support produces a different phrase, `does not support async tools`.

The engineer has two routes. Leaving `async_tools` out of the creation request starts the session without the feature; that field is spelled `asyncTools` in the Java and PHP SDKs and `AsyncTools` in the C# and Go SDKs. If the ticketing product needs async tools, the other route is to contact support.